Resume first, then change tools: that is the order when a Claude API assistant turn has paused and ends in a server-tool result. A text-only system message is valid in that position, which can suggest that any system message would be, yet one announcing a new or withdrawn tool is rejected with a 400. The announcement needs a user message before it, and the turn carrying `tool_result` blocks serves. This applies to `role: "system"` messages holding a `tool_addition` or `tool_removal` block under beta `mid-conversation-tool-changes-2026-07-01`.